# Worked Example: Interpreting Four Claude Compliance API Records

Suppose that `GET /v1/compliance/activities` in the Claude Compliance API returns these items. They are abridged: `actor` and other fields are left out, and angle brackets mark placeholders.

```json
[
  {"type": "org_sso_connection_activated",
   "connection_id": "<connection A>", "connection_type": "OktaSAML"},
  {"type": "org_sso_connection_deleted",
   "connection_id": "<connection A>"},
  {"type": "org_purview_sensitivity_label_updated",
   "action": "unblocked"},
  {"type": "org_office_agents_otlp_settings_updated",
   "otlp_headers_change": "set"}
]
```

**Records one and two.** Both refer to the same single sign-on (SSO) connection, because their `connection_id` values match. The deletion record does not say what kind of connection was removed. Among the activated, deactivated and deleted types, `connection_type` exists only on `org_sso_connection_activated`, where "OktaSAML" and "GenericOIDC" are example values. Matching the IDs shows that the deleted connection was activated as "OktaSAML". The match is not always possible, since `connection_id` is optional and nullable on all three types.

**Record three.** A Microsoft Purview sensitivity label was removed from the organization's list of blocked labels. The value `"unblocked"` covers two cases: removal of the label on its own, and removal as part of unlinking the tenant. An addition to the list would read `"blocked"`, and `"unspecified"` is the remaining value.

**Record four.** Non-empty OpenTelemetry export headers were submitted in the Office agents monitoring export settings. It does not follow that they changed, because resubmitting an unchanged value is also recorded as `"set"`. The record cannot settle the matter, since header values are never included. The field's other values are `"cleared"` and `"unspecified"`, and null means that the update did not set or clear the headers.